**Decision guide: does the Virtual Claude Workshop fit your job?**

Three questions help a prospective attendee judge whether Anthropic's Virtual Claude Workshop matches what they need.

**Is your work the kind it addresses?** The intended audience is business leaders in Finance, Operations, Marketing, HR, Legal and Sales whose days are spent mainly in documents, spreadsheets, decks and workflows that cross several tools. Anthropic says the workshop focuses on the product, on the people who build it, and on the work attendees do every week. A leader whose weekly tasks look like that is the person it was designed for.

**Do you want to build something yourself?** Attendees spend 45 minutes making something real for their own role, and Anthropic describes this as "hands-on from the first minute." The tools named for the exercise are:

- Claude
- Claude for Excel and PowerPoint
- connectors across Google Workspace, Salesforce, Slack and Jira

Attendees do not work without help. Teams from Anthropic and from Tenex, which presents the workshop with Anthropic, are on the call to unblock them.

**What do you want to have afterward?** Each attendee leaves with a guide titled "Your First Week with Claude." It is personalized and already saved by the time they leave, and Anthropic describes it as ready to open Monday morning. The guide is intended to give the attendee a plan rather than a pile of notes.